**What to parse after requesting a role's permissions**

A client that calls `GET /v1/compliance/organizations/{org_uuid}/roles/{role_id}/permissions` on the Claude API receives an object rather than a bare list. The permissions themselves form an array of objects under `data`. A true-or-false value about remaining records sits under `has_more`. A value that may be a string or may be null sits under `next_page`, so parsing code has to accept both types. These three fields make up the response of List Compliance Role Permissions.